Searching the Things task manager from Claude Desktop is covered by three tools that share the `search_` prefix: `search_todos`, `search_advanced` and `search_items`. Alongside them sits a fourth tool called `show_item`, the only one in its set whose name begins with `show_`. The extension that ships this group is Things (AppleScript), listed in the Claude marketplace.